**Zoom Contact Center Campaign SDK methods**

The Zoom Contact Center Campaign SDK offers eight methods, as listed in the Contact Center Web Reference Map of the Zoom plugin for Claude in Anthropic's knowledge-work-plugins repository. The first four, `open()`, `close()`, `show()` and `hide()`, share their names with Campaign SDK events that the map also lists. The other four are `endChat()`, `waitForInit()`, `waitForReady()` and `updateUserContext()`.

```
open()
close()
show()
hide()
endChat()
waitForInit()
waitForReady()
updateUserContext()
```